**Chaining steps so that each one can be checked**

A job prepared for work with AI becomes checkable piece by piece when every piece has a single purpose. For each piece you state what goes in, what is done to it and what comes out, and whatever comes out is precisely what some later piece takes in. This inputs, process and outputs structure is taught in "Break a workflow down into steps," a lesson of AI Fluency for Scientists (beta) on Claude Academy.